The Rate limits page of the Claude Console, at `platform.claude.com/spending/rate-limits`, is where workspace rate limits are set. Choose a workspace in the **Workspace** dropdown, then click **Edit** next to a model. A workspace rate limit can restrict requests per minute, input tokens per minute, or output tokens per minute. It can hold the workspace below the organization's limits but not raise them.